**Dataplane V2 and Calico for Claude Managed Agents sandboxes on GKE**

Dataplane V2 and Calico are the two ways for a GKE cluster to enforce NetworkPolicy, which is required when the cluster runs self-hosted Claude Managed Agents sandboxes. Autopilot already has Dataplane V2. Calico is an option on a Standard cluster. The two are not equal in one respect: the optional hostname egress mode of the `cma-sandboxes` Helm chart needs Dataplane V2.